React, Vite and Tailwind are the tools for the frontend scaffold that the Long-Horizon Coding Agent Demo's agent sets up at the very start of a build, alongside the types that frontend and backend share. Both come before the CDK infrastructure and Lambda handlers of the next phase. The file `prompts/BUILD_PLAN_TEMPLATE.md` in anthropics/riv2025-long-horizon-coding-agent-demo, a repository Anthropic built for the AWS re:Invent 2025 demo and has since archived, calls this opening step Phase 1 of its agent build order.